Gamma's implementation of Claude was a small engineering job, by the account of co-founder Jon Noronha. "Implementing Claude took a couple days and about ten lines of code," he said in Anthropic's customer story about the AI-powered presentation platform. After that quick implementation the team had Claude up and running, and its A/B test of Claude 3 Haiku against the existing solution gave results that surprised the team.